**Turning a Python function into an MCP prompt**

Developers who have already added tools or resources to a Python Model Context Protocol (MCP) server will find that reusable instruction templates are declared in a similar way. They write a function that builds the prompt, then put a decorator above it that supplies a name and a description. The decorator for this job is `@mcp.prompt(name=..., description=...)`.

```python
@mcp.prompt(
    name="format",
    description="Rewrites the contents of the document in Markdown format."
)
```